# Trade-off memo: ask for another review, or delete and start over?

**Situation.** We replaced the logo on our live Linked billing app (Claude Platform OAuth, in beta), the app through which customers link their organizations so we can bill requests to them. Anthropic reviewed the change and rejected it.

**Where that leaves us.** The status reads **Not approved**. The new logo wasn't rolled back and remains in effect. Customers who had already linked are still linked, but only people on the **Test users** list can make new connections. We can't publish the app again ourselves, and another edit won't trigger a new review.

**Option A: contact Anthropic support.** This is the way to ask for another review. The app, its client ID, and its existing links stay as they are while we wait.

**Option B: delete the app and create a new one.** In the Claude Console, we would save or discard unsaved changes on the **Settings** tab, click **Delete app** under **Danger zone**, and confirm with **Delete app**. The app's row menu on the OAuth apps page also has **Delete**. The costs are these:

* Deletion can't be undone, and it unlinks every customer.
* The client ID stops working, every OAuth token is revoked, and requests that bill a customer are refused.
* Anthropic doesn't email our customers, so we'd have to warn them first.
* The replacement gets a new client ID and starts in testing, where only test users can link.
* Each customer has to link the new app, and the spend caps they set don't carry over.

**Recommendation.** Option A. Deleting would cut off the customers we can bill today, and the new app would still need a review before it went live.